**Q: Why does `await client.messages.batches.list(...)` hand me only part of my batches? I expected the full list.**

List methods in the Claude API are paginated, and awaiting one in the Anthropic TypeScript SDK returns a single page. The items of that page are in its `data` property:

```typescript
const page = await client.messages.batches.list({ limit: 20 });
for (const messageBatch of page.data) {
  console.log(messageBatch);
}
```

To cover everything, loop over the call with `for await ... of`. The SDK then yields items across all pages and fetches further pages automatically as they're needed:

```typescript
for await (const messageBatch of client.messages.batches.list({ limit: 20 })) {
  console.log(messageBatch);
}
```

Use the first form when one page at a time is what you want, and the second when you need every item.